**Anthropic Python SDK 0.12.0: redirects**

Version 0.12.0 of the Anthropic Python SDK (anthropic-sdk-python) was published on 2024-01-25 with a single feature, a change to the client's default behavior. It enabled following redirects by default. A redirect is an HTTP response that points the request to a different URL, and from this release the client went on to that URL without the developer turning the behavior on.